A real-estate listing tool has a description-writing agent that the team revises often. One developer wants a batch of runs to name precisely the revision he tested. His workaround has been to create a duplicate agent for every batch.

Duplicates are unnecessary in Claude Managed Agents, where agents are persistent and meant to be created once. A session, one run of an agent, can reference a particular agent version. In the Java SDK (`beta()` namespace), `.agent(...)` accepts either a plain ID or the typed `BetaManagedAgentsAgentParams`, which carries both ID and version:

```java
var session = client.beta().sessions().create(SessionCreateParams.builder()
    .agent(BetaManagedAgentsAgentParams.builder()
        .id(agent.id())
        .version(agent.version())
        .build())
    .environmentId(environment.id())
    .asyncTools(BetaManagedAgentsSessionAsyncToolsEnabledParams.builder().build())
    .build());
```

`agent.version()` supplies the version from the agent object, and `environmentId` names the environment, the configuration that the session runs in.